The tide-chart service behind a marina-booking site rejects the agent's calls as unauthenticated. It expects its key in a header called `X-Tide-Token`, and what arrives there is the sandbox's `cma_ph_` placeholder. The site uses self-hosted Claude Managed Agents, where the egress gateway, `cma-egress`, substitutes the real secret of an environment variable credential into outgoing requests.

Out of the box, the gateway makes that substitution in one header only: `Authorization`. A placeholder in any other header isn't replaced until that header is allowed.

To allow it, list `X-Tide-Token` together with `Authorization` in the `egress.swap_header_names` setting. For the Docker Compose stack, the equivalent is `CMA_EGRESS__SWAP_HEADER_NAMES` in `.env`. The setting covers request headers only, because the gateway never puts a value into a URL or a body.